**Q: My manager told me to go through the Windows fleet checklist before we roll out Claude for Government. Is that really meant for my team, and what does it cover?**

It is meant for IT administrators and desktop engineering teams who are preparing a Windows fleet for Claude Desktop connected to Claude for Government. You work through it before pushing the app, to confirm what your devices and policies need. Several items relate to a virtual machine that Claude Desktop runs on each device. Two features depend on it: Cowork, which is the agentic workspace in Claude Desktop, and Advanced file analysis in Chat. Once every item is in place, you move on to delivering the managed settings and the app itself.